**When "wait and try later" applies to a customer token refresh**

Waiting and resending is allowed after a rate limit or a marked refusal only if it answered the first attempt. In Anthropic's Python sample for Linked billing, a Claude Platform OAuth feature in beta, a first-attempt `429`, or a `503` carrying both `retry-after` and top-level `"type": "error"`, clears the hold on the stored tokens and surfaces as `httpx2.HTTPStatusError`. The waiting is left to you. A second attempt happens only after a lost first one, so there every non-`200` response, these included, ends in `RefreshOnHoldError` with the hold kept.